**Q: If I send a Claude Tag workspace update with three settings and one is invalid, the other two still get saved, don't they?**

They don't. Update Slack Workspace in Anthropic's beta Organization API stores nothing from a request in which any value is refused:

```
POST /v1/organizations/claude_tag/slack_workspaces/{id}
```

The update is partial in a different sense: it touches only the settings you include. A setting left out of the request keeps its current value, and a setting sent as null is cleared so that the Slack workspace inherits it. After a refusal, correct the bad value and send all three settings again, since none of them was stored.